**Dreams are listed under Managed Agents, so one Managed Agents beta header should unlock everything, shouldn't it?**

It doesn't. In Claude Managed Agents, a dream is an asynchronous job that reads a memory store plus past session transcripts and writes a reorganized store. Dreams are in research preview on the Claude API, and their endpoints have their own requirement: the `dreaming-2026-04-21` beta header. If `managed-agents-2026-04-01` is the only beta on the request, you get no access to dreams, even though that value is the correct one for session calls.

Both headers are listed as required for the feature. When you build requests by hand, check that `dreaming-2026-04-21` is present on every dream call. The SDK picks the right header for each call on its own.